**Deciding whether Rails Query fits a task**

Lewis Buckley's Rails Query plugin, listed in the Claude marketplace, queries a Rails app's database through the `rails query` command. The questions below match a task against what its listing describes.

**Which Rails version does the app run?** The plugin is described for Ruby on Rails 8.2+ apps. An app on an earlier release is outside that description.

**Does the task change data?** Rails Query runs read-only queries, which look at data and leave it as it is. Inserting, updating or deleting records is not what the plugin is listed for.

**In what form is the query written?** Both ActiveRecord and SQL are supported. ActiveRecord is the Rails way of reaching tables through Ruby models, while SQL addresses the database in its own language.

**Is the question about structure?** Someone who wants to learn how the database or the models are laid out can use schema and model introspection, which examines the structure itself.

**Is the question about how a query runs?** The plugin supports EXPLAIN, the statement that shows a database's plan for executing a query.

**Is the result long?** Pagination, which splits results into pages, is among the listed features.

**Does the query need to run remotely?** Rails Query offers remote execution via Kamal, a deployment tool.

The first two questions settle eligibility: a Rails 8.2+ app and a read-only task. The other five identify which listed capability of Rails Query applies.